# How to split an oversized Agent Skill into several files

When Claude activates an Agent Skill in Claude Code, the contents of the skill's SKILL.md are loaded into the context window, the same space your conversation occupies. A single 2,000-line file consumes a lot of that space and is unpleasant to maintain. The remedy is progressive disclosure: essential instructions stay in SKILL.md, and detailed material moves to separate files that Claude reads only when needed.

1. **Check the length.** As a rule of thumb, SKILL.md should stay under 500 lines. Past that, consider whether some content belongs in reference files.

2. **Create the directories that the agent skills open standard suggests.** Use `scripts/` for executable code, `references/` for additional documentation, and `assets/` for images, templates or other data files.

```text
codebase-onboarding/
  SKILL.md
  scripts/
  references/
    architecture-guide.md
  assets/
```

3. **Move the detail out.** A long explanation of system design, for instance, becomes `references/architecture-guide.md`.

4. **Link each file and say when to load it.** In SKILL.md, write something like:

```markdown
Read [the architecture guide](references/architecture-guide.md)
only when someone asks about system design.
```

With this instruction, a question about system design brings the guide into context, while a question about where to add a component never loads it. The context window holds something like a table of contents instead of the entire document.

5. **Tell Claude to run scripts, not read them.** A script in the skill directory can execute without its contents entering context, so only its output consumes tokens. State in SKILL.md that each script is to be run.